**Skip all approvals and Auto modes for web fetch**

Skip all approvals mode lets Claude fetch any link without asking in a Cowork task on your computer. Auto mode puts each fetch through an automatic check, which can block the fetch or ask you. If you leave either mode during a task, Claude can ask again about links that it could fetch before, including links you typed. This describes the latest Claude Desktop; earlier versions and cloud tasks can differ. It doesn't apply to deployments with an organization's own model provider.